Who needs to be on the call? A developer at a theater group is scheduling one session to connect the group's own Azure key to Claude, which powers its program-notes generator, and has invited only herself.

Customer-managed encryption keys (CMEK) with Azure Key Vault need authority on two sides. In Claude, the person must be an Organization Admin on Claude Platform, or an Owner or Primary Owner on Claude Enterprise. Claude Enterprise customers should also learn beforehand which features turn off or change under CMEK. In Azure, someone must be able to create keys in the vault and assign RBAC roles on it. Creating Anthropic's service principal in the Entra tenant takes Application Administrator, Cloud Application Administrator, or an equivalent custom role. She should invite whoever holds each of these, unless she holds them all herself.